January 19, 2027 was the date Anthropic gave for a default change on Claude Enterprise plans. The schedule appeared in a Claude changelog entry dated December 18, 2026, which stated it as a future event. The feature set to turn on by default that day was having Claude find verification codes, in which Claude looks up a site's two-step verification code in a connected app, such as email, and enters it after the user approves.